**My history is identical between requests, but I switch Claude models partway through a chat. Since nothing was edited, the thinking blocks have to carry over, right?**

An unchanged history isn't enough to conclude that, because the Claude API runs two checks. On preserved-thinking models such as Claude Fable 5.2 or Sonnet 5.5, the conversation check compares what you sent (system prompt, tools, earlier messages) with the record in each `thinking` block's `signature`. A separate model check decides whether the current model can read a given block at all. The signature also records which model produced the block. Unchanged history satisfies the conversation check, but when a conversation switches models, the model check is its own question and needs to be considered separately.